A legal team on Google Workspace may want its document review grid delivered as a Google spreadsheet instead of an Excel file. Anthropic's claude-for-legal repository covers this case with the Google Sheets Output Spec, a reference file for the corporate-legal plugin's tabular-review skill. Sheets and semantics match the Excel version exactly, and only the mechanics differ. The choice of format belongs to the user: if Claude can produce either one, its instruction is to ask, summed up as "don't guess from your environment."